On a constrained machine, a web integration built with the Zoom Meeting SDK should carry fewer unnecessary UI overlays and should stay away from heavy background effects. This recommendation is stated specifically for constrained hardware. It is one of the practical checks in the Meeting SDK web performance and CPU reference that belongs to the partner-built Zoom plugin in the anthropics/knowledge-work-plugins GitHub repository.